Multi-tenant use of the quinbook ticketing system from Claude, covering more than one company, runs through `me_switch_company`. Access itself begins with an OAuth login in which the user supplies their own quinbook credentials. This login method and this multi-tenant mechanism belong to the Quinbook plugin in the Claude marketplace.